`additionalProperties: false` is set in the MCPB manifest schema v0.4, and it means that any key the schema does not define is rejected. MCPB is the format that packages a local stdio MCP server with its runtime. The manifest reference of the `build-mcpb` skill, part of the `mcp-server-dev` plugin, advises adding a `"$schema"` key to the manifest to get validation in the editor:

```json
"$schema": "https://raw.githubusercontent.com/anthropics/mcpb/main/schemas/mcpb-manifest-v0.4.schema.json"
```